Every morning Aisha, who maintains firmware tooling on a remote build machine, starts a Claude Code session over SSH from Claude Desktop. She keeps a sticky note reminding herself to ask for a separate copy of the repository, because on the days she forgets, Claude edits the project folder itself.

The note can go. In the Claude Desktop Code tab, **Worktree** runs a session in its own Git worktree, an isolated copy of a project that is a Git repository, and it is off by default. A saved local or SSH environment can carry it as a default: Aisha sets **Worktree** when she creates that environment, or edits the existing one and sets it there.

This is also the route when the prompt box is in the middle of the window and a saved local or SSH environment hides the **Runs on** menu.